One row of the correlation table in the On-Call Kit's deploy-rollout reference concerns tests that skip the sender. The pattern has two parts: a deploy "succeeded" but the downstream notification never fired, and every prior "end-to-end" test injected its payload downstream of the sender. Together these usually mean the sender has never actually been tested. The reference says to treat the pipeline as unverified from the front door and to test from the true entry point before trusting any component.